Whether a spend cap can be restored after removal depends on where it lives in Claude Managed Agents. On a single session, the budget is create-only and its removal is one-way. On a scheduled deployment, the cap can be cleared and added again, and it gets copied onto every session fired. This second kind is the deployment budget.